A contractor building a kiosk app for a museum has the video library initialized on Windows. He holds a session name and a signed token, and wants to know where those two values go and what to do about sound at the moment of entry.

In the Zoom Video SDK for Windows, they go into a `ZoomVideoSDKSessionContext`. The VSDK_SkeletonDemo pattern, shown in the samples guide of the Zoom plugin for Claude, sets `sessionName`, puts the JWT in `token`, sets `audioOption.connect` to `false`, and hands the context to `joinSession`:

```cpp
ZoomVideoSDKSessionContext ctx;
ctx.sessionName = L"session";
ctx.token = L"jwt";
ctx.audioOption.connect = false;
sdk->joinSession(ctx);
```

The strings `L"session"` and `L"jwt"` stand for his own values. Audio is left off here because the guide's pattern is to connect it in a callback rather than during the join: `onSessionJoin()` calls `sdk->getAudioHelper()->startAudio()`.